**Reference: five dimensions of pilot success metrics**

Anthropic's enterprise AI transformation guide for life sciences advises that no pilot should launch until concrete success metrics are set, and that stakeholders should both understand and accept them. According to the guide, these metrics typically span five dimensions.

**Adoption metrics** show how many people use the tools and how often. Daily active users, feature use, and session frequency across teams all belong here.

**Efficiency measures** record time saved and productivity gains. The guide's example is report preparation falling from weeks to hours.

**Quality metrics** confirm that outputs meet the organization's standards. Measures include accuracy in data extraction, error rates, and first-pass approval rates.

**Scientific and regulatory impact** follows the outcomes that matter. The guide lists faster discovery timelines, improved trial recruitment and retention, earlier safety-signal detection, and higher-quality submissions.

**Satisfaction scores** capture the user experience. They draw on Net Promoter Scores, task difficulty ratings, and willingness to recommend the tool.

The dimensions ask different questions of the same pilot. Adoption asks whether people use the tool, efficiency whether it saves time, quality whether its outputs are good enough, impact whether scientific and regulatory outcomes improve, and satisfaction what the experience is like for users.

Two intervals govern how the numbers are used. Weekly tracking is meant to catch issues early, and monthly review is meant to spot trends. Changes to the pilot should follow from the data and not from assumptions. The guide says that working this way builds accountability and confidence in the organization's AI program.